**Q: My teammate wants our PHP event loop to approve whatever Claude Managed Agents pauses on, so runs never stall. Reasonable?**

Don't do that. With the `auto` permission policy in Claude Managed Agents (the PHP SDK's `beta` namespace), a tool call can pause and wait for approval, and your session event-stream loop is what answers. That loop should never reply `allow` to every paused call. For a run that nobody is watching, the right reply is `deny`.

A paused call appears as an `agent.tool_use` or `agent.mcp_tool_use` event whose `evaluatedPermission` is `ask`:

```php
if (in_array($event->type, ['agent.tool_use', 'agent.mcp_tool_use'], true)
    && $event->evaluatedPermission === 'ask') {
    // Paused for your decision; unattended runs answer deny
}
```

The decision goes back through `$client->beta->sessions->events->send()`.